**Is there a rule of thumb for feeding request data to `ant`? I've seen flags, heredocs and `@` paths in examples and can't tell when each applies.**

Let the shape of the data decide. The `ant` CLI for the Claude API has three input mechanisms:

- **Flags** suit scalar fields and short structured values, such as `--max-tokens 1024` or `--model '{id: claude-opus-5-6}'`.
- **A stdin document**, in JSON or YAML, suits nested or multiline bodies, such as an agent definition with a long system prompt.
- **`@file` references** pull a file's contents into a string or binary field, as in `system: "@./prompts/researcher.txt"`.

They can be combined in one command. Fields from a stdin document are merged with your flags, and the flags take precedence. Since a stdin document can name any file you can read, accept one only from a trusted source.